# Decision guide: is speculative prompt caching a fit for your Claude API application?

Speculative prompt caching is a Claude Cookbook pattern (published May 15, 2025) aimed at one metric: time-to-first-token (TTFT), the wait before a response begins. It lowers TTFT by warming the prompt cache during the time a user spends composing a query. Three questions show whether it suits an application.

**Is the context known before the question?** This is the deciding condition. The Cookbook example has a user about to ask about SQLite's b-tree implementation, and the two files involved, `btree.h` and `btree.c`, are downloaded before any question exists. If the context can't be assembled until the question has been read, there is nothing to send early.

**Is the context large?** The pattern targets large contexts. The two SQLite files come to about 150k tokens.

**Is there a typing period to use?** Warming starts the moment the user begins typing and finishes in the background. On submission, the Claude API answers from the warm cache. A flow with no gap between context and question offers no time for that background work.

**What adopting it involves.** The application sends one additional request ahead of the real one. In the example, written with the Anthropic Python SDK for `claude-sonnet-5-5`, that request asks for a single output token and contains only the context message:

```python
args = copy.deepcopy(DEFAULT_CLIENT_ARGS)
args["max_tokens"] = 1
await client.messages.create(
    messages=messages,
    model=MODEL,
    **args,
)
```

`DEFAULT_CLIENT_ARGS` holds the `system` prompt and a `max_tokens` of 4096. Working on a deep copy keeps the same system prompt for the warming call while leaving the 4096 limit intact for the request that answers the user.